**Pointing a new Docker Compose host at an existing MCP tunnel**

A Docker Compose host joining a Claude Enterprise MCP tunnel needs to know which tunnel it serves and which images it runs. After `mkdir -p mcp-tunnel/config`, give that deployment directory a `data` directory with mode `0700`, owned by user and group `65532`:

```bash
sudo install -d -m 0700 -o 65532 -g 65532 data
```

The tunnel is identified by `TUNNEL_ID` and `TUNNEL_DOMAIN`. `PROXY_IMAGE` pins the `tunnel-gateway` image by digest, and `TUNNEL_CLIENT_IMAGE` pins `tunnel-client`. All four values come from the host that was set up first, and they go in `.env`.